`--max-hold-min` caps how long a Claude Code self-hosted runner (public beta, Team and Enterprise plans) holds an idle session under `--hold-idle-file`, which requires v2.1.311 or later. It must be higher than `--release-idle-session-min`, or nothing is held. This command releases idle sessions after 30 minutes and a held session at most 4 hours after it went idle:

```bash
claude self-hosted-runner \
  --environment-secret-file /etc/claude/environment-secret \
  --base-dir '<writable-dir>' \
  --release-idle-session-min 30 \
  --hold-idle-file /var/lib/claude-hold/hold-idle \
  --max-hold-min 240
```

Replace `<writable-dir>` with your own directory.